**I want Claude Code to never write outside my repo. Is there one switch that covers everything?**

Not a single one. The closest is `permissions.blockWritesOutsideWorkingDirectories`, available from Claude Code v2.1.314:

```json
{
  "permissions": {
    "blockWritesOutsideWorkingDirectories": true
  }
}
```

With it set to `true`, the `Write`, `Edit`, and `NotebookEdit` tools refuse to write outside the working directories in all permission modes, even `bypassPermissions`. Some of Claude Code's own files, plan files for example, are exempt. The gap is everything that isn't one of those tools: shell commands, MCP tools, and programs launched by hooks aren't restricted by this key. To control where shell commands can write, add sandboxing on top.